# How to build one shared client with custom retries and a timeout in Java

Services that call the Claude API from many classes can set their network policy once, on the builder of the Anthropic Java SDK client.

**Step 1: Pick a retry count.** The `maxRetries` builder method sets how many times a failed request is sent again. The count applies to the errors that the SDK retries: connection errors and timeouts, 408 Request Timeout, 409 Conflict, 429 Too Many Requests, and 5xx server errors. One override exists. A response that carries `x-should-retry` with the value `true` or `false` is retried or not according to that header, whatever its status code is.

**Step 2: Pick a default timeout.** The `timeout` builder method takes a `java.time.Duration`, which becomes the default for all method calls made through the client.

**Step 3: Build the client.**

```java
import com.anthropic.client.AnthropicClient;
import com.anthropic.client.okhttp.AnthropicOkHttpClient;
import java.time.Duration;

AnthropicClient client = AnthropicOkHttpClient.builder()
    .fromEnv()
    .maxRetries(4)
    .timeout(Duration.ofSeconds(30))
    .build();
```

Here a retryable failure gets up to four retries, and calls default to a 30-second timeout.

**Step 4: Check your streaming calls.** A timeout for the whole request does not exempt streams. With `Duration.ofSeconds(30)`, a stream that is still running after 30 seconds is ended, even while data keeps arriving. Before sharing this client with code that streams long responses, confirm that the duration is longer than those streams need.